**Our Windows machines have execution policy set to Restricted, yet Claude Code runs my `.ps1` hook scripts without complaint. How is that possible?**

Claude Code adds `-ExecutionPolicy Bypass` by default whenever it spawns PowerShell, whether for a tool call, a hook, or a status line command. That bypass is scoped to the spawned process, and it exists so that `.ps1` scripts and module imports work on Windows installs where Restricted is the default. There is a firm limit: a process-scope bypass never overrides a `MachinePolicy` or `UserPolicy` set through Group Policy, so those policies still apply on machines where an administrator has configured them. If you want Claude Code to drop the bypass and follow the machine's effective execution policy, set the environment variable `CLAUDE_CODE_POWERSHELL_RESPECT_EXECUTION_POLICY` to `1`.